A tool that retrieves the content of a particular skill version depends on this call:

```
GET /v1/skills/{skill_id}/versions/{version}/content
```

One cloud platform leaves that download endpoint unsupported, even though Skills themselves are usable there with every model through the Messages API. The same platform also limits the feature by hosting, allowing it solely on deployments hosted on Anthropic. These are the terms under which Agent Skills, Claude's packaged instructions and resources, are available on Microsoft Foundry.